An operations engineer whose team reaches Claude through AWS is searching her notes for an `estrg_` ID for the team's bucket, because a colleague on another setup uses one. She cannot find it.

Through Claude Platform on AWS, she needs a different identifier. An External Storage is a bucket in the organization's own cloud account that Anthropic writes inference data to, and when its `provider_config.type` is `aws`, its ID on this platform is the bucket ARN:

```
arn:<partition>:s3:::<bucket_name>
```

Here `<partition>` is the partition of the bucket's region, and `<bucket_name>` is the bucket's name. She passes that ARN as the `external_storage_id` path parameter of the beta Get External Storage endpoint, `GET /v1/organizations/external_storage/{external_storage_id}`. The ARN form applies to AWS-type storage through Claude Platform on AWS; otherwise the ID starts with `estrg_`.